The `policy/` directory of Anthropic's openshell-policy quickstart holds the files that govern network access for Claude Managed Agents sessions in NVIDIA OpenShell sandboxes. Each kind of agent has a folder `policy/profiles/<p>/` containing `ceiling.yaml` (owned by a person and signed), `policy.yaml` (the starting grants) and `task.md`. `policy/signers.yaml` lists the public keys trusted to sign ceilings. `policy/base.yaml` holds what every sandbox needs: it matches `../openshell/policy.yaml`, with the API's host and port as placeholders, and a test holds those two files to the same grants.